**Design note: why bundle rules are reviewed before redaction**

Redaction in Claude Code's self-hosted Agent Proxy works by substitution. In the check that the proxy sends to Anthropic, each redacted header or query value is replaced by one fixed string, `redacted-by-agent-proxy`. Rules in Claude Tag bundles that look at such a value therefore meet the placeholder and not what the session sent. The outcome depends on how a rule is written.

| Kind of rule | Behavior once the value is redacted |
| :- | :- |
| Blocks by comparing the value | Stops matching, so it no longer blocks those requests |
| Uses `!=` or another negated test | Matches every request that has the header or parameter |
| Tests only whether the header or parameter exists | Same as before |

The first two rows fail in opposite directions. A comparing rule loses its matches, which removes a block, while a negated rule gains matches on all traffic that carries the name. Only presence checks keep their meaning. The guidance that follows is to leave unredacted any value that a bundle rule compares.

This also sets the order of work for a rollout:

1. For each name you plan to redact, read the rules in your Claude Tag bundles and drop the name if a rule compares its value.
2. Set the environment variable, `SELF_HOSTED_AGENT_PROXY_REDACT_HEADERS` or `SELF_HOSTED_AGENT_PROXY_REDACT_QUERY_KEYS`, in the proxy's systemd service file or its Kubernetes pod spec. The strip setting, `SELF_HOSTED_AGENT_PROXY_STRIP_HEADERS`, is an environment variable set in the same place.
3. Restart the proxy.